**Four routes to a company-specific Claude plugin**

A team that wants one of Anthropic's role plugins to fit its own company has four routes. It can change which external tools the plugin links Claude to, teach Claude about the organization, rewrite how tasks are carried out, or create something new where nothing exists yet. Anthropic labels these, in order, swap connectors, add company context, adjust workflows and build new plugins. Connectors are the links between Claude and outside tools such as CRMs or data warehouses. This four-part list comes from the README of anthropics/knowledge-work-plugins on GitHub.